Context-Specific Guidelines follow the tone matrix in the guideline template of the Brand Voice plugin, a Tribe AI plugin for Claude Cowork. Four contexts are covered: cold outreach, discovery calls, proposals and RFPs, and social media. All four use one structure, made up of the overall tone, the opening approach that works, a list of do's, a list of don'ts, and an example in the form of a sample opening line.